**`escalator` in the KYC Screener template**

`escalator` is the Write-holder among the three isolation tiers of the KYC Screener managed-agent template in Anthropic's `anthropics/financial-services` repository. It has the `Read`, `Write` and `Edit` tools and no connectors, and it does not touch the onboarding documents that the template treats as untrusted. Its output is a spreadsheet file at `./out/escalation-<packet>.xlsx`.